When a pull request to the Anthropic C# SDK lists dozens of unrelated "changed" files, an out-of-date base can be the cause. Rebasing onto the current default branch before requesting review avoids it, and that default branch, `main` on the public repository, is also where pull requests should be aimed. One branch is off limits to both pushes and pull requests: release automation owns it, and a stray commit there breaks the sync. The CLAUDE.md of anthropics/anthropic-sdk-csharp identifies that branch as `next`.